While preparing to discuss a fund's track record, a managing partner is asked which investments account for its headline multiple, and how much of that value has been cashed out versus still held on paper.

The Chronograph GP plugin, available in the Claude marketplace for general partner teams, has a component built around this question: `chronograph-tvpi-attribution-by-company`. TVPI stands for total value to paid-in capital. Working from Chronograph investment metrics, the component decomposes the fund's total value / TVPI into per-company contributions. It splits those contributions into realized and unrealized value, which answers the cashed-out-versus-held part of the question. It also ranks the top contributors and the top detractors, so the partner can name both the companies that lifted the fund's result and those that pulled it down.